# The Example Settings Files for Claude Code

Claude Code is Anthropic's agentic coding tool that lives in the terminal. Its GitHub repository, anthropics/claude-code, includes a folder named `examples/settings` that holds sample settings files. They are primarily intended for organization-wide deployments, and they are starting points that an administrator is expected to adjust to fit the organization's needs.

A warning in the folder's README defines their status. The examples are "community-maintained snippets which may be unsupported or incorrect," and the person who uses them is responsible for the correctness of their own settings configuration.

The README compares three of the files in a table:

- `settings-lax.json`
- `settings-strict.json`
- `settings-bash-sandbox.json`

Each row of that table names a restriction, such as blocking plugin marketplaces or denying the web fetch and search tools, and marks which of the three files apply it.

Claude Code settings exist at several levels, which together form the settings hierarchy. The example files may be applied at any of those levels. The level still matters, because certain properties take effect only if they are specified in enterprise settings. The README gives three examples: `strictKnownMarketplaces`, `allowManagedHooksOnly` and `allowManagedPermissionRulesOnly`. A file containing one of these can be placed at another level, but the property will not take effect there.

For complete documentation on all available managed settings, the README points to https://code.claude.com/docs/en/settings.